**Q: I assumed every Capabilities setting in Claude Desktop on 3P works with the Admin Console. That includes turning off Claude.ai sign-in, right?**

No. In Claude Desktop on 3P (third-party deployments), an Admin Console badge marks the managed-configuration keys that also work with that kind of deployment, and some Capabilities keys lack it. `disableDeploymentModeChooser`, named "Disable Claude.ai sign-in" in the app, has no badge. Neither do `requireCoworkFullVmSandbox` ("Require full VM sandbox") and `deploymentMode` ("Deployment mode"). For these three, rely on the general delivery routes: an MDM profile, the local configuration file, or a bootstrap server, unless a label on the key's entry says otherwise.